**Q: We're A/B testing, and a single thread might bounce between `claude-mythos-5` and `claude-mythos-5-2`. Will either model reject the other's reasoning?**

Neither direction fails, but only one direction keeps the reasoning. The model's reasoning travels in `thinking` blocks in the conversation history. Claude Mythos 5.2 can read blocks that Claude Mythos 5 produced, so a thread moving up to `claude-mythos-5-2` retains its earlier reasoning.

The reverse doesn't work: Claude Mythos 5 can't read Claude Mythos 5.2's blocks. The API drops them, and the request succeeds instead of returning an error. For your test, this means turns served by Claude Mythos 5 run without any reasoning that Claude Mythos 5.2 contributed earlier in that thread, and no failed request will flag it.